Boris Cherny, creator of Claude Code at Anthropic, said he often hears one question from engineering leaders: should they give everyone tokens and let them experiment, or start with a pilot in some subset of the organization? Speaking with DoorDash co-founder Andy Fang on Office Hours, he said the advice he usually gives is to "give everyone tokens because you don’t know who the innovation’s going to come from."